An essay-feedback service grades homework in bulk overnight. Its developer tries to slow a trial school's workspace in two ways at once and sends this body for the batch rate limit group:

```json
{
  "limits": [
    { "type": "requests_per_minute", "value": 50 },
    { "type": "enqueued_batch_requests", "value": 1000 }
  ]
}
```

The reply is a 400 error, and the first setting hasn't changed either.

The list endpoints of Claude Platform's Rate Limits API can return limiter types that can't be set, and `enqueued_batch_requests` is one of them. The Set Workspace Rate Limits endpoint checks the whole request before changing anything, so a single invalid entry means that nothing is applied, including the valid entry beside it.

Dropping the second entry fixes the request, since `requests_per_minute` is the one settable type for a `batch` group. The endpoint needs Admin API credentials and isn't offered on Claude Platform on AWS.